**September's Google Slides sessions aren't labeled as Google**

*People here used the Claude add-in for Google Slides in September 2026, yet my exported local sessions show no `office_agents/google_slides` for that month.*

The Compliance API started recording the Google values (`office_agents/google_docs`, `office_agents/google_sheets`, `office_agents/google_slides`) on October 5, 2026. On a Claude Enterprise local session, `product_surface` is derived from the most recent activity. A Google add-in session whose latest activity fell on or before that date can show plain `office_agents`.

The label isn't fixed, either. Should the user return to one of those sessions and work in it, the value switches to the matching Google one. Overwrite your stored `product_surface` on each sync instead of caching the first value you saw.